**How to extend a Cube financial model from Claude**

The Cube Software listing in the Claude marketplace connects Claude to Cube through the Cube MCP (Model Context Protocol) server. One of the uses that it describes is extending the customer's financial model by creating formulas, dimensions and tags. A sensible order of work is to look first and add second.

1. **See what the model already holds.** Ask Claude to explore the model. The server lets it examine companies, the chart of accounts and dimensions such as Department, Entity, Product, Time and Scenario.
2. **Choose the kind of addition.** The listing names three ways to extend the model: a formula, a dimension or a tag.
3. **Ask Claude to create it.** The tool list has a matching entry for each:

```
create_formula
create_dimension
create_tag
```

4. **Know the neighboring tools.** Those three belong to a set of nine creation and action tools. The other six are `create_dashboard`, `create_planning_table`, `create_task`, `create_workflow`, `duplicate_scenario` and `initiate_import`.

According to the listing, Claude works directly on the customer's governed Cube data. The stated result is that "every answer and every change uses the same definitions, models, and numbers your team already trusts." That claim covers changes as well as answers, so it applies both to the exploration in step 1 and to the creation in step 3.